Tomás manages a regional sales team and has been offered a move into operations. He is unsure whether to accept, and he wonders what other people did at the same fork in their careers.

His question fits `ask-how-others-handle-this`, one of the skills included in SuperMe, a plugin in the Claude marketplace. According to the SuperMe listing, this skill is meant for whenever the user asks what to do, how to handle something, whether to do it, or how others have handled it in their business, work or career. Tomás is asking both whether to do something and how others handled it.

He does not need formal phrasing. The skill's description says it covers even a casual "what do you think" or "should I". After selecting "Add to Claude" on the SuperMe listing, he could describe the offer and ask, "Should I take it?"